**Q: Do we have to set up SCIM before anyone can use Claude for Government? And what does it actually do?**

SCIM is optional. It is the standard protocol an identity provider uses to push users and groups to a connected service automatically. When it is connected to Claude for Government, accounts are created, updated, and deactivated in step with your agency's directory.

If you skip it, each user is created at their first sign-in. Connecting SCIM does not close that path either: someone your directory has never sent still gets an account on first sign-in, provided a sign-in rule covers them. A sign-in rule is a routing rule that runs when a person signs in and places them in an organization.